break-trace is the skill in the Claude marketplace's GL Reconciler plugin that root-causes a reconciliation break, meaning a mismatch between the general ledger and the subledger. As the plugin's listing describes it, the skill traces a break to its source transaction or posting. It follows the audit trail from the break row back to the originating entry on each side, then states what differs and why.